**Q: Honestly, terminals put me off. I'd love to try Claude Code, but I've always understood it to be command-line only. Am I out of luck?**

You can use Claude Code without a terminal. The Claude desktop app includes Claude Code in its Code tab.

That route has a plan condition: the Code tab offers Claude Code on a Pro, Max, Ultra, Team or Enterprise plan. If you're on one of those plans, open the Claude desktop app and go to the Code tab.

The terminal version is still worth installing if you plan to follow material built around the `claude` command. Later lessons of the Claude Academy course Building with the Claude API use that command, so following along with them requires Claude Code in your terminal.